Fifteen days is the shortest substantive response window among four regulations compared for data subject requests, and it applies to LGPD, Brazil's privacy regulation. Extensions under LGPD are described only as limited, and no deadline is given for an initial acknowledgment. The comparison, which also includes GDPR, UK GDPR and CCPA/CPRA, appears in the compliance-check skill of Anthropic's Legal Productivity Plugin. Because regulatory requirements change frequently, the skill asks users to confirm them against authoritative sources.